**Can someone give me a curl command to delete a Code Artifact via the Claude Compliance API?**

Set `ARTIFACT_ID` to the Artifact's tagged ID (such as `cart_abc123`) and `ANTHROPIC_COMPLIANCE_API_KEY` to your compliance API key, then run:

```bash
curl https://api.anthropic.com/v1/compliance/apps/code/artifacts/$ARTIFACT_ID \
    -X DELETE \
    -H 'anthropic-version: 2026-10-21' \
    -H "Authorization: Bearer $ANTHROPIC_COMPLIANCE_API_KEY"
```

The key travels as a Bearer token in the `Authorization` header, `-X DELETE` sets the method, and `anthropic-version` is `2026-10-21`. Verify the variable's value before pressing Enter: the command permanently deletes the Code Artifact and all its versions, and the deletion cannot be undone.